**Can the rest of a paused batch turn be watched as it arrives?**

Not through a batch. A developer who returns a resumption token in a new Claude Message Batch has to submit a non-streamed request, because batches have no streaming support. Switching to `/v1/messages` isn't a dependable workaround either, since moving the turn between endpoints might fail with `resumption_token_unusable`. For Resumable Messages (beta) turns that paused in a batch, the rule is to leave streaming off.